**Side by side: a follow-up question on Claude Opus 5.5 and on Claude Haiku 4.5**

Two services on the Claude API answer a question with thinking on, store the response with its thinking block (the record of Claude's reasoning), and send everything back with an ordinary follow-up message. The application code is identical. The second request is counted differently.

**Claude Opus 5.5** keeps thinking from all earlier turns. A kept block counts at the length of the full thinking, whether or not its `thinking` text has any content. In one example on this model, the first request had 64 input tokens and produced 505 output tokens, with hidden thinking making up 163 of them. The follow-up came to 583 input tokens, so the unseen reasoning was carried into the input.

**Claude Haiku 4.5** keeps only the turn in progress by default. A user message that isn't a tool result makes it strip the earlier blocks. Claude Sonnet 4.5, Claude Opus 4.1, Claude Opus 4 and Claude Sonnet 4 do the same on platforms that still serve them, whereas Claude Haiku 5.5 does not share this default.

| First turn's thinking, seen from the follow-up | Claude Opus 5.5 | Claude Haiku 4.5 |
| --- | --- | --- |
| Uses the context window | Yes | No |
| Counts toward `max_tokens` | No | No |
| Billing | Input | Not billed |

Two conditions refine the comparison. If the next message is a tool result, the turn is still open, and Claude Haiku 4.5 has not yet stripped anything from it. And turning thinking off for the follow-up is not a way to erase history, since earlier-turn blocks can stay in context and be billed as input with thinking off.